Imagine a release manager who has already uploaded a plugin version and now wants members to receive it, just as the Claude Enterprise organization's customer-managed encryption key becomes unavailable. The promotion fails, and a rollback to an earlier version would fail too, with `400` and either `cmek_key_network_blocked` or `cmek_key_disabled` (a `503` can occur as well). Both actions are the same Plugins API operation, the served-version change made with `POST /v1/organizations/plugins/{plugin_id}`, which is blocked until the key is restored.